Results from an analytics agent cannot rely on the person asking to check whether they are right, since that person doesn't know how. Anthropic traces this challenge to a shift in who consumes the data model: where a data expert like a data scientist once queried it, agents now do so for people whose data expertise varies. The point is made in the discussion of data foundations in Anthropic's June 2026 article "How Anthropic enables self-service data analytics with Claude".